**A changed file doesn't appear when reviewing a Claude Code cloud session**

Suppose Claude ran a formatter during a Claude Code cloud session, and a reformatted file is absent from the comparison with the base branch. Before the first push, edits produced by commands Claude ran can be left out in this way. Later in the session, edits newer than the most recent push can be left out too. Telling Claude to commit and push brings such a file into view. The gap belongs to the file list of the diff view, and it arises when that view compares against the base branch.